Developers who run their Claude API integration with thinking off, and want comparable behavior on Claude Sonnet 5.5, need the lowest thinking setting the model offers. That setting skips up-front thinking, the reasoning done ahead of a reply, and it works when effort is `high` or lower. To select it, set the `type` field of the `thinking` parameter to `between_tools`, so the request carries `thinking: {"type": "between_tools"}`.